Two groups in the hiring-screener skill's onboarding checklist, part of Anthropic's Small Business plugin, deal with pay and access. Payroll and benefits covers the employee record, pay rate, pay schedule, classification, tax withholding, benefits enrollment along with its deadline, and the start of paid time off (PTO) accrual. Access and accounts covers email, phone, any software the hire needs, building or shop keys, the alarm code, vehicle assignment and a fuel card.